The `ChatBot` class is the portable part of Anthropic's example Claude customer support agent. It encapsulates the interactions with the Anthropic SDK through two main methods, shown in Python as `generate_message`, which calls the API, and `process_user_input`, which handles each incoming user input. You can port this class to any language. The user interface is different: it is built with Streamlit, a Python framework, so its code is given in Python only.